Dark text on a light background for main content is what counts as production formatting on a finished pitch deck. A delivered deck should also keep to its template's colors and fonts and show the logo in the correct position. Claude verifies these points under Template Compliance, one group in the pre-delivery Final Quality Checklist of the pitch-deck skill, which the Pitch Agent plugin in Anthropic's anthropics/financial-services repository uses to fill investment banking PowerPoint templates.